A Microsoft Entra Global Administrator doesn't need a Claude account to let their tenant, the organization in Microsoft Entra, use Claude's Microsoft 365 connector. Without one, they approve in Microsoft Entra, and with one, they can do it from Claude. A third path is a link that an Owner sends from Claude: open it, sign in, review the permissions, accept. One approval serves the tenant. Because it may include permissions to change content, deciding what Claude can do should follow immediately after the connector is approved.